**Pulling a flagged plugin before the review is finished**

Sometimes a plugin flagged by a nightly security job should not stay in members' hands while its files are examined. The choice then turns on whether the action must be undoable and on who owns the plugin. For an organization-owned plugin there is a way to withdraw it that can be reversed, and there is also a permanent way to take a plugin away. Both are offered by the Plugins API, which is available to Claude Enterprise organizations only.